**Q: I'm writing the loop that sends prompt cache keep-alives to the Claude API. Is fire-and-forget fine, or does it need retry logic?**

Plan for retries, because rate limits can refuse a keep-alive (a `max_tokens: 0` request sent every 4 minutes on the unchanged prefix to keep the 5-minute cache warm).

Anthropic ran into this on August 26, 2026, testing Claude Fable 5.1 with 45-minute pauses between turns. Three sessions sent each keep-alive request only once, lost requests to rate-limit refusals, and were left out of the mean. The reported keep-alive cost, $0.71 USD per 5-issue session, is the mean of six further sessions that sent any refused keep-alive request again within two seconds. A send-once loop does not match the setup behind that figure.